Writing a million tokens to the cache costs more than sending them as ordinary input, and reading them back costs much less. Against a base input price of $10 per million tokens, the 1-hour write is $20 and the 5-minute write is $12.50, while each read of those million tokens is $0.25, or 2.5% of the base. Other Claude models can have a different read percentage. These are the prompt caching rates of Claude Mythos 5.1, which is open only to organizations verified through Anthropic's verification programs.